An IT service desk keeps every raw model response in a database and assembles the outgoing chat afresh for each request. Its agent on Claude Mythos 5.2 works on the request right after history is condensed, then fails on the following one.

The database still holds the original `thinking` blocks. On Claude Mythos 5.2, the Claude API's preserved-thinking check validates those blocks against the conversation before them, so turns kept verbatim after client-side compaction must go out with their `thinking` and `redacted_thinking` blocks removed. The first request removed them, but the next rebuild had no way of knowing and loaded them again.

A harness that re-derives its transcript from such a store needs a recorded marker. Save the compaction boundary with the conversation, and have every rebuild omit thinking from assistant turns older than it. Each request then strips the same blocks, including after a restart.